A software team building a code-review helper on Azure has always pasted a static secret into its service configuration, and now plans to use a Claude Mythos model. Claude in Microsoft Foundry supports two authentication methods: API keys and Microsoft Entra ID tokens. For Claude Mythos models, the method to use is Entra ID tokens, so this team should move off the static key for that work.

An API key is copied from the Foundry portal and sent in the `api-key` or `x-api-key` header. An Entra ID token is obtained from Entra ID, after enabling Entra ID authentication for the Foundry resource, and is sent as `Authorization: Bearer {TOKEN}`. Both methods call endpoints of the form `https://{resource}.services.ai.azure.com/anthropic/v1/*`, where `{resource}` is the Foundry resource name.